**Q: I treat `session.error` as fatal and exit my stream loop. Should I keep doing that for a Managed Agents session with async tools?**

No. In a Claude Managed Agents session with async tools, the agent writes scripts that call its tools, and Anthropic's servers run those scripts. They can stay open after a `session.error` event, so log the error and continue reading. The text is in `event.error.message`. A Python handler that returns `True` only when the turn is over treats it like this:

```python
def handle(event) -> bool:
    if event.type == "session.error":
        print(f"Session error: {event.error.message}")
    elif event.type == "session.status_idle":
        return event.stop_reason.type != "requires_action"
    return event.type == "session.status_terminated"
```

The error branch falls through to `False`, and the loop goes on.